`POST /v1/memory_stores` creates a memory store in Claude Managed Agents, a workspace-scoped set of text files that persists across sessions. Two related endpoints under the same base path archive a store and list its memories:

```
POST   /v1/memory_stores
POST   /v1/memory_stores/{memory_store_id}/archive
GET    /v1/memory_stores/{memory_store_id}/memories
```

The feature is in public beta under the `agent-memory-2026-07-22` header. Sending `managed-agents-2026-04-01` alongside it on a memory store request returns a 400. Archiving has no unarchive counterpart.